Chemists using a lab notebook product can launch a literature search run by Claude. While adding a token allowance for these searches, the developer asks three things: which unit to specify, what the number covers, and how to hand over a partly spent allowance from an earlier request.

The `task_budget` object in `output_config` (task budgets are in beta, header `task-budgets-2026-03-13`) has one field for each question:

- `type` is always `"tokens"`.
- `total` is the number of tokens Claude can spend across the agentic loop, with thinking, tool calls, tool results and output all included.
- `remaining` is optional and holds the budget remainder carried over from a prior request. Leaving it out makes it default to `total`.

A new search therefore needs only two fields. Decrementing `remaining` while also resending the full history under-reports the budget.

```json
{"type": "tokens", "total": 100000}
```